**Q: I read through the MCP Contributor Ladder looking for what a working group lead does and couldn't find a definition. Did I miss it?**

You didn't miss anything. The Model Context Protocol project spreads this across three documents. The Contributor Ladder covers the project's contributor roles (Contributor, Member, Maintainer, Core Maintainer, Lead Maintainer, Community Moderator) along with their requirements and privileges. The group-level roles, which are WG Member, WG Lead and IG Facilitator (WG meaning working group, IG meaning interest group), get their definitions in the Working Groups and Interest Groups document. If your next question is which role has authority over which, look in the Governance document, because that is where authority between roles is set.